A warehouse inventory portal built on Spring Security lets staff log in with Claude accounts. The login is refused because the framework expects RS256, while the token's header shows `alg` as ES256.

This is the default for Sign in with Claude, a Beta Service: Anthropic signs each ID token with ES256 until the app is switched to RS256 in the Claude Console. Spring Security's OAuth 2.0 login can be set to match. The developer configures a resolver that returns ES256 as the expected algorithm. Spring's [Advanced Configuration](https://docs.spring.io/spring-security/reference/servlet/oauth2/login/advanced.html) page for OAuth 2.0 login covers this setup.

Configuring the resolver is the first approach to use, because the Console switch to RS256 is meant for libraries and services that can't verify ES256. The resolver affects only which algorithm the portal accepts. It has no effect on how Anthropic signs.